**Two page types among the organization list methods (Go)**

Not every organization list method in the Anthropic Go SDK returns the same pagination type. Listing the workspaces of a telemetry destination, or listing project tag keys, produces a `pagination.PageCursor`. Listing organization webhook endpoints with GET /v1/organizations/webhooks produces a `pagination.Page` instead, holding `anthropic.BetaOrganizationWebhookEndpoint` items. The beta method behind that webhook request is `client.Beta.Organization.Webhooks.List`.

```go
var params anthropic.BetaOrganizationWebhookListParams
page, err := client.Beta.Organization.Webhooks.List(ctx, params)
// page: *pagination.Page[anthropic.BetaOrganizationWebhookEndpoint]
```